The MCPToolset sits in a request's `tools` array and decides which tools of a remote Model Context Protocol (MCP) server are enabled and how each is configured. It is part of the beta MCP connector in the Claude Messages API. The API enforces that its `mcp_server_name` matches a server name defined in `mcp_servers`, as `example-mcp` does in this Python SDK call:

```python
client = anthropic.Anthropic()

response = client.beta.messages.create(
    model="claude-opus-5-6",
    max_tokens=1000,
    messages=[{"role": "user", "content": "What tools do you have available?"}],
    mcp_servers=[
        {
            "type": "url",
            "url": "https://example-server.modelcontextprotocol.io/sse",
            "name": "example-mcp",
            "authorization_token": "YOUR_TOKEN",
        }
    ],
    tools=[{"type": "mcp_toolset", "mcp_server_name": "example-mcp"}],
    betas=["mcp-client-2025-11-20"],
)
```